The `k12-lesson-differentiation` skill, which adapts an existing lesson into tiered versions, sets type rules for the printable pages Claude designs. Titles and table headers are dark text, never white text on a filled bar, because such a bar photocopies as a black block. Body text is at least 12 point. A label on a writing space is set at the same size as the question it answers. The skill is published in the GitHub repository anthropics/k12-teacher-skills.